**When message threads reached the TypeScript Vertex package**

Message threads gained API support in Anthropic's TypeScript package for Google Vertex on 2026-10-22. A team that uses Claude through Google Vertex from TypeScript and is checking whether its installed package includes that addition should compare its version number with 1.1.0. That release of the Anthropic TypeScript Vertex SDK (`packages/vertex-sdk`) was the one that added message threads.